**An API key entry nobody asked for**

After generating the listing file for his unit-conversion server, hobbyist Anders found a block requiring an API key. His Model Context Protocol (MCP) server needs no key, and he wonders whether he misconfigured something.

The block comes from the template. Running `mcp-publisher init`, a command of the official CLI for the MCP Registry (currently in preview), creates a `server.json` metadata file whose package entry can include this array:

```json
"environmentVariables": [
  {
    "description": "Your API key for the service",
    "isRequired": true,
    "format": "string",
    "isSecret": true,
    "name": "YOUR_API_KEY"
  }
]
```

The `YOUR_API_KEY` item uses five fields: `name`, `description`, `isRequired`, `format` and `isSecret`. The generated file is meant to be edited as necessary, and the MCP Registry quickstart removes this whole array for its weather server example. Anders does the same, also deleting the comma after the `transport` object so the JSON stays valid.